**Defaults of `false` and `1000000` in a configurable hook**

Strict mode off and a maximum file size of 1000000 are the defaults in the sample Claude Code hook script for Configuration-Driven Hooks, from the plugin-dev toolkit's hook-development reference. The script reaches them by two routes. With no configuration file on disk, it sets them outright:

```bash
strict_mode=false
max_file_size=1000000
```

With a file present, each jq query carries the same value as a fallback:

```bash
strict_mode=$(jq -r '.strictMode // false' "$CONFIG_FILE")
max_file_size=$(jq -r '.maxFileSize // 1000000' "$CONFIG_FILE")
```

Here `$CONFIG_FILE` points to `.claude/my-plugin.local.json` under `$CLAUDE_PROJECT_DIR`, and the fallback mechanism is jq's `//` operator.